Marta maintains an MCP server for a logistics firm and has a bookmarked proposal about removing sessions. She wants to check her implementation against it line by line before a release. The document is SEP-2567, "Sessionless MCP via Explicit State Handles", a Standards Track proposal for the Model Context Protocol. Peter Alexander authored and sponsored it, it was created on 2026-03-11, and its pull request is #2567.

Its status is Final, and that changes how Marta should use it. A Final SEP is kept as a historical record of the design as it was accepted, and protocol changes made afterwards do not appear in it. She can read SEP-2567 to learn why sessions were dropped, but for the requirements her server must meet she should check the current MCP specification and its changelog.